A backend developer named Tomás starts a long index rebuild from a Claude Code cloud session through a claude.ai connector, then keeps the browser tab open and watches it through lunch, afraid that walking away will lose the answer. He doesn't need to stay. The rebuild is an MCP task, a long Model Context Protocol tool call that runs on the connector's server. In cloud sessions and claude.ai chats, you can leave while such a task runs. Once it completes or fails, Claude usually collects the result without being asked, and this holds even when the session has stopped for inactivity.

Because pickup is usual and not guaranteed, Tomás has a fallback. If he returns and sees no result, he sends any message in that session, which makes Claude Code check the task again.